**Q: I'm new to Managed Agents. Does Claude Code have a command that sets one up from a web page or a template?**

Claude Code 2.1.290 added a command for this, in two forms:

```
/claude-api managed-agents-onboard <url>
/claude-api managed-agents-onboard <quickstart-name>
```

Given a URL, the command sets up the Managed Agents pattern that the page describes, as `ant apply` files. Given a quickstart name, it builds a Console quickstart template with the `ant` CLI. One such template is `deep-researcher`:

```
/claude-api managed-agents-onboard deep-researcher
```

Choose the URL form when you have a page describing the pattern you want, and the name form when you want to start from one of the Console's quickstart templates.